# Interview exercise: expose only two MCP tools to Claude

**Prompt.** A remote Model Context Protocol (MCP) server at `https://mcp.example.com/sse` requires OAuth and offers many tools. Write a Messages API request body for the Claude API that uses the MCP connector (beta) and enables only `tool1` and `tool2` for `claude-opus-5-6`.

**A strong answer.**

```json
{
  "model": "claude-opus-5-6",
  "max_tokens": 1000,
  "messages": [{"role": "user", "content": "List the open items."}],
  "mcp_servers": [
    {
      "type": "url",
      "url": "https://mcp.example.com/sse",
      "name": "example-mcp",
      "authorization_token": "YOUR_TOKEN"
    }
  ],
  "tools": [
    {
      "type": "mcp_toolset",
      "mcp_server_name": "example-mcp",
      "default_config": {"enabled": false},
      "configs": {
        "tool1": {"enabled": true},
        "tool2": {"enabled": true}
      }
    }
  ]
}
```

**Follow-up 1: How does the toolset find its server?** The string in `mcp_server_name` equals the server's `name`. A candidate who has migrated code from the deprecated `mcp-client-2025-04-04` format may add that the four connection fields (`type`, `url`, `name`, `authorization_token`) were the same before and after the move.

**Follow-up 2: Is this setup sent once or every time?** Every time. The Messages API takes `mcp_servers` and a matching `mcp_toolset` on each request.

**Follow-up 3: Who renews the token?** The application does. For an OAuth server it obtains the access token, refreshes it, and supplies the current value as `authorization_token`.

**Follow-up 4: Which beta header goes with the request?** The Claude API takes any one of `mcp-client-2026-11-21`, `mcp-client-2026-09-15` or `mcp-client-2025-11-20`. Claude Models on Google Cloud (Anthropic managed) takes the same three. On both platforms the connector is in beta for all models, through the Messages API and through Managed Agents.